A CSV on an auction-catalog company's server looks suspiciously short, and the developer wonders whether rows are missing. The file is Anthropic's eligibility list for zero data retention (ZDR), used to check which client companies are eligible.

The Claude API's beta request that lists versions (`client.beta.user_profiles.eligibility_lists.list` in the Python SDK, beta `platform-efs-attestation-2026-11-05`) supplies the values to check against. It returns a `data` array and `next_page`:

```json
{
  "data": [
    {
      "type": "eligibility_list",
      "id": "elst_011CZkZEw1jJdr7oATSiWoB2",
      "policy": "efs_edc_20261119",
      "file": {
        "size_bytes": 8012345,
        "sha256": "9f86d081884c7d659a2feaa0c55ad015a3bf4f1b2b0b822cd15d6c15b0f00a08"
      },
      "created_at": "2026-12-01T17:00:00Z"
    }
  ],
  "next_page": null
}
```

Before using the CSV, the developer compares its size with `size_bytes` and its SHA-256 hash with `sha256`. If either value differs, the whole file must be downloaded again.